**Which SDK languages retry a Claude Haiku 5.5 refusal mid-stream?**

*We run Java, Go, and Python services, all streaming Claude Haiku 5.5. Will the refusal fallback behave identically in each?*

It won't. Client-side fallback is beta SDK middleware that retries refused requests on models you list, and its streaming behavior on Claude Haiku 5.5 depends on the language, because refusals from Claude Haiku 5.5 come with no credit token.

- **TypeScript, C#, Java, Ruby:** these refusals are never retried in a stream.
- **Python, Go, PHP:** they are retried in a stream only before any output.

Your Java service therefore gets no streaming retry, while Go and Python get one only when the refusal arrives before any output. Check the stop reason on the final message in all three services.